Five analysis skills come with Anthropic's bio-research plugin for life science researchers. Two concern single-cell data (Single-Cell RNA QC and scvi-tools), one runs pipelines (Nextflow Pipelines), one converts lab instrument output (Instrument Data Converter), and one helps with choosing research problems (Scientific Problem Selection). The plugin's `start` skill presents all five in a table for Claude to list during orientation.